A staff attorney at a logistics company is preparing a demand letter when the background check shows that the target is far larger than his employer. He wonders whether to get the draft written first and show it to his boss afterward. The cease-desist skill in Anthropic's claude-for-legal ip-legal plugin sets the opposite order.

The practice profile keeps a list of automatic escalations under `## Enforcement posture`, with triggers such as a customer, a bigger counterparty, a patent matter or a press-attracting matter. If counterparty diligence surfaces anything on that list, the skill routes the matter to the approver named in the profile. That approver signs off before drafting, not after, and Claude is told not to draft until the approver has agreed to go forward. The diligence memo lists each trigger it surfaced.